Every new single-cell RNA-seq dataset that reaches Priyanka's bench gets checked a little differently. One student uses an old script, another follows a blog post, and she cannot tell whether differences in their results come from biology or from how the data was cleaned up.

The single-cell-rna-qc skill addresses this step. It is a skill that gives Claude a specific ability: performing quality control on single-cell RNA-seq data using scverse best practices. It supports single-cell data processing, one of the common research and discovery uses of Claude for Life Sciences, where Claude synthesizes days of bioinformatics and computational analysis in minutes with automated cell population identification.

Priyanka can have her students run quality control through Claude with this skill, so each dataset is checked according to scverse best practices and no longer by an improvised method.